A workspace serving a customer's own bucket in Enterprise Frontier Safeguards (EFS) is linked to that customer and to no other. The platform, a business that serves its own customers with Claude, makes the link and sends the customer's traffic through the workspace. Attached to the workspace are the customer's bucket and, if the customer holds one, the customer's key.